**Q: Our brand material is a real mix: a few slide decks, some Gong calls, and a lot that's only in my head. Can Tribe AI's Brand Voice plugin work from all of that together?**

Yes. The guideline-generation skill in the Brand Voice plugin for Claude Cowork accepts any combination of four kinds of input:

- A discovery report from the plugin's discover-brand skill, which arrives structured and pre-triaged.
- Brand documents in PDF, PPTX, DOCX, MD or TXT format, either uploaded or taken from connected platforms.
- Conversation transcripts from Gong, Granola, manual uploads or Notion meeting notes.
- Direct user input about the brand's voice and values.

Your decks count as brand documents if they are in one of those formats, the Gong calls count as transcripts, and what you describe yourself counts as direct input.